**`ERR_FILE_NOT_FOUND` instead of the session viewer**

*With the latest ant CLI, `ant beta:sessions connect --web` opens a tab saying "File not found". Since the URL only works once, I assume I've burned it and must restart?*

Not if you are within 2 minutes of the URL being printed. The latest version of `ant` opens the Claude Managed Agents session viewer by way of a file in your system's temporary directory, and that file redirects the browser to the real URL. When a browser has no access to that directory, you get an error like "File not found" or `ERR_FILE_NOT_FOUND`.

This failed attempt doesn't use up the URL's single opening. Copy the URL from your terminal and paste it into the address bar of a browser on the same machine before the 2 minutes run out.